`server-side-fallback-2026-07-01` is the beta header that turns on server-side fallback, the feature in which the API retries a refused request on another model and returns one response. The feature is in beta on two platforms: the Claude API and Claude Models on Google Cloud (Anthropic managed). Ten models support it:

- `claude-fable-5-2`
- `claude-mythos-5-2`
- `claude-fable-5-1`
- `claude-mythos-5-1`
- `claude-fable-5`
- `claude-opus-5-6`
- `claude-opus-5-5`
- `claude-opus-5`
- `claude-sonnet-5-6`
- `claude-sonnet-5-5`